**Agents on the Claude API: from one response to a loop**

One call to the Claude API produces one response. That is enough to answer a question, but automating a workflow takes more: Claude has to act, look at what came back, decide what to do next, and continue. This pattern is called an agentic workflow.

An agent is an autonomous version of Claude that runs both sides of the messaging loop with no human in the middle. It receives a task, picks a tool, and executes code repeatedly until Claude decides that the task is complete. The short description is Claude in a loop of observe, decide, act, repeat.

The simplest implementation of this loop has five steps:

1. The application sends Claude a message with tools available.
2. Claude replies with either a final answer or a request to use one of the tools that the developer defined.
3. The application's code executes the requested tool.
4. The application sends the tool's result back to Claude.
5. The cycle repeats for as long as the response's stop reason is `tool_use`.

The stop reason is a field on each response that says why the reply ended. A value of `end_turn` means that Claude is done, and any other value besides `tool_use` also ends the loop.

The exchange reads like a conversation with alternating turns. The user starts it, the agent calls a tool, the tool returns a result, and the agent keeps going until it has an answer.

Writing this loop is optional. Developers who would prefer not to own it can use managed agents, which run this exact loop for them on Anthropic's infrastructure.